Multi-model topologies are arrangements in which a team of models shares a task, such as a strong lead model with a cheaper helper. In an eval-driven cost-reduction search for a Claude-powered app, they are Step 6, the last lever in the search order. A topology deserves consideration only after a task-shape preflight, a check on whether the task's structure suits a team at all. For most apps the right time to try one is never.